Out of habit from writing shell scripts, Mei wraps values in quotation marks. She created her `.env` file in the root of Anthropic's Agent SDK workshop repository (anthropics/agent-sdk-workshop), put her key in quotes, and the agent still reports "ANTHROPIC_API_KEY is not set". The file exists and sits in the right place, so the formatting of the line is what remains.

The workshop expects the key line in `.env` to have exactly this form, with her own key after the equals sign:

```
ANTHROPIC_API_KEY=sk-ant-...
```

There must be no quotes around the value and no trailing spaces after it. Mei deletes the quotation marks, moves her cursor to the end of the line to look for stray whitespace, saves the file, and runs `./workshop check` to verify that the key is found.